Where to stay, on which dates, for how many guests and within what price range: these four criteria can all be set as filters when searching Airbnb listings through Claude. The marketplace entry on claude.com that names them says other filters exist as well. They belong to Airbnb Search & Listings, a Desktop Extension offered in Claude's plugin marketplace.